The Superpass plugin in the Claude marketplace, which explains where the chip is in a passport or ID card, names its maker as "system operator". Its developer tier is Verified. According to the marketplace's definition of that tier, "Verified plugins come from developers whose identity Anthropic has verified," so the label refers to Anthropic's verification of the developer's identity.